**`inferenceCredentialHelperWindows`**

`inferenceCredentialHelperWindows` gives Windows devices their own path to the credential helper, the executable that prints the inference token for Claude Desktop on 3P. Use it when one configuration covers Windows along with macOS or Linux, and keep the macOS and Linux path in `inferenceCredentialHelper`.

```json
{
  "inferenceCredentialHelper": "/opt/corp/bin/corp-cred-helper",
  "inferenceCredentialHelperWindows": "C:\\Program Files\\Corp\\cred-helper.exe"
}
```

Windows runs that executable with the main helper's arguments, timeout, cache time and environment variables. The key is ignored on macOS and Linux.